Devon writes a monthly newsletter for independent bookkeepers and is putting together a roundup of finance tools that connect to Claude. For each entry he wants one sentence in the vendor's own words, so readers can tell how the product presents itself.

For Kick, the sentence comes from its plugin listing in the Claude marketplace at claude.com/marketplace/plugins/kick-co. The listing describes Kick as "the accounting ledger that helps you scale your judgment." Devon can quote that line exactly and attribute it to the listing, since it is the listing's own description and not an independent assessment. The same page carries a shorter tagline as well, "Search, categorize, edit, and report in Kick," which says what the plugin does once it is added to Claude.